**Claude Tag admin settings and memory notes**

Claude Tag's admin settings on claude.ai give Owners of a Claude organization direct control over memory notes, the notes that Claude saves for use in later threads. There an Owner can view, edit, and delete a channel's notes, which apply to that one channel. The same three actions are available for the workspace notes, which cover the whole workspace. This route sits alongside the usual one of asking Claude in the channel to change a note.